Reviewer findings can overlap, and each one needs checking against the code before anyone acts on it. In a Claude Managed Agents (beta) engineering team, the lead agent handles both jobs, along with the original change, the fix, the design decisions and the final summary. Review and testing go to specialists running in parallel. No orchestration code expresses this sequence. It is written in the lead's `system` prompt, shown here as a Python SDK argument:

```python
system="Make the change yourself. Then, in parallel, send the changed paths and invariants to three Concurrency reviewers and the module path and test command to Test writer. Merge and de-duplicate the reviewers' findings, check each against the code before acting on it, fix, and have Test writer re-run. Keep design decisions and the final summary for yourself."
```